**Q: Can I update CLAUDE.md straight from a GitHub PR review?**

Yes. First run `/install-github-app` in Claude Code, which installs the GitHub Action. After that, tag `@claude` in PR comments to add learnings to `CLAUDE.md`, the repo's shared file of rules for Claude, as part of the review. A review comment can state the fix and the rule together:

```
nit: use a string literal, not ts enum  @claude add to CLAUDE.md to never use enums, always prefer literal unions
```

This practice is called "Compounding Engineering," because each correction makes every future Claude Code session better.